**Do web search and fetch force me into unrestricted networking?**

*I thought any agent using the built-in web tools needed the network wide open. Mine only searches and fetches a handful of known sites.*

Yours doesn't need it. In Claude Managed Agents (beta), an agent that uses only `web_search` and `web_fetch` can run under `limited` networking as long as you can name its sites. In that mode the environment's `allowed_hosts` list governs those two tools as well, so put the sites there:

```json
{
  "type": "limited",
  "allowed_hosts": ["example.com", "*.example.com"]
}
```

One side effect deserves attention: each host added to `allowed_hosts` becomes reachable by the sandbox too. Code that the agent runs there can contact the same hosts that you listed for the web tools.